**Dictating to Claude Code without holding a key**

Someone who wants to speak a prompt in the Claude Code CLI without keeping a finger on a key, and without waiting through a warmup, can record with two separate keypresses. The first press begins the recording and the second sends what was said, provided the transcript is at least three words long. This behavior is called tap mode. It is the alternative to hold mode, the default push-to-talk style of voice dictation. Signing in with a Claude.ai account and having a local microphone are both necessary.